**Q: Got a `redacted_thinking` block full of gibberish. How do I decode it?**

You don't decode it. In the Claude Messages API, a redacted thinking block has `type: "redacted_thinking"` and a `data` string that is opaque and encrypted. When you send the block back in a later request, pass it unchanged, with `data` exactly as the API returned it in the previous response:

```json
{"type": "redacted_thinking", "data": "<data as returned>"}
```

Its shape differs from a regular `thinking` block, which carries readable `thinking` text and a `signature`. The redacted form has neither of those fields, only `type` and `data`, so code that copies blocks field by field must handle it as a separate case.